Consider a streaming support tool where an engineer asks for a no-downtime plan to move a 2 TB orders table, then sees nothing while Claude reasons. The tool's designers don't want to display the reasoning; they want one line saying what is being worked on. That need matches thinking titles, a beta feature of the Claude Messages API. The streamed request sets `thinking.display` to `"titles"` and sends the `thinking-display-titles-2026-12-01` beta, and the tool shows the status lines as they arrive.